Raising a requests-per-minute (RPM) limit and troubleshooting a failed call lead to the same company when Claude runs in Amazon Bedrock on `bedrock-mantle`. RPM limits are enforced by AWS within Bedrock, and AWS Support is the contact for changing them. If three calls failed, collect the `request-id` of each of the three responses, add your AWS account ID, and send them to either AWS Support or your AWS account team.